A first version of a chart or diagram does not have to be the final one. Follow-up questions and requests for adjustments are both possible with the visuals Claude builds in chat, so a user can refine one step by step during the same conversation. This holds for the diagrams, charts, and interactive visuals that Claude generates using HTML and SVG, a beta feature of Claude web and desktop.